**Handling Retool users and invites from Claude**

Eight tools deal with people in a Retool workspace connected to Claude. Users have two, `retool_list_users` and `retool_get_user`. User invites have six: creating, listing, getting and deleting are named `retool_create_user_invite`, `retool_list_user_invites`, `retool_get_user_invite` and `retool_delete_user_invite`, while setting and deleting an invite attribute are named `retool_set_user_invite_attribute` and `retool_delete_user_invite_attribute`. The plugin that supplies all eight is Retool, listed in the Claude marketplace.